Tomasz is writing a small admin tool for a publishing house. His first draft places an editor's email address at the end of the URL, on the assumption that the address tells the server whose role to change.

The Claude API's Update User endpoint identifies the member by the ID of the User. That ID goes in the `user_id` path parameter, a string, in the route `POST /v1/organizations/users/{user_id}`. A User ID looks like `user_01WxYzAbCdEfGhJkMnPqRsTu`, so a request for that member goes to this URL:

```
https://api.anthropic.com/v1/organizations/users/user_01WxYzAbCdEfGhJkMnPqRsTu
```

Tomasz changes his tool to hold each editor's User ID and to insert it into the path. The JSON body then carries the new organization role in the `role` parameter. In a shell script, a variable such as `$USER_ID` can fill the same position in the URL.